A CI job, a pre-commit hook, or a batch script needs a command that runs without an interactive session. Claude Code can be called that way, with another program's output piped in and the instruction supplied as an argument:

```bash
git log --oneline -20 | claude -p "summarize these recent commits"
```

Here `git log` supplies the text to summarize, and the `-p` flag is what makes the Claude Code run non-interactive.